A franchise company runs a separate Zoom account under its main one for each branch. Its systems engineer is writing a tool to list the branch accounts, add one when a branch opens, detach one when a branch is sold and view a branch's details.

Zoom calls these sub accounts. The granular OAuth scopes reference (`granular-scopes.md`) in the partner-built Zoom plugin, in Anthropic's knowledge-work-plugins repository, lists only `:master` scopes, with no `:admin` form, for three of the four tasks:

- List sub accounts: `account:read:list_sub_accounts:master`
- Create a sub account: `account:write:sub_account:master`
- Disassociate a sub account: `account:delete:sub_account:master`

Getting sub account details is the exception, listed with both `account:read:sub_account:master` and `account:read:sub_account:admin`. Since scopes are the permission strings tied to each endpoint, an `:admin` scope appears only for the details lookup, and the rest of her tool depends on `:master` scopes.